Applicants with questions about hosting Claude Corps fellows, or about intake, matching and contracts, could bring them to an open Q&A held as part of a live webinar. There were two sessions with identical content, and a recording was promised to all registrants. The event, run by Anthropic with CodePath and Social Finance, was "Claude Corps Cohort 2: How to Become a Host Organization".